**Old one-day setup tokens piling up on an MCP tunnel (Claude Enterprise)**

*During testing our Owner made a lot of one-day setup tokens. They've all lapsed, so I can forget about them, right?*

Have them revoked. A token counts toward its tunnel's maximum until it is revoked, and expiry doesn't change that. Each Claude Enterprise MCP tunnel can have 20 setup tokens and 20 connect tokens. If 15 lapsed setup tokens were never revoked, only 5 places remain for new ones. Connect tokens, which let tunnel clients connect and receive requests, follow the same rule, so replaced ones keep counting until they are revoked too. For setup tokens the normal routine already handles this: an Owner revokes the token after setup, because a running install doesn't need it.